**`agent_id` and `agent_type` in hook input**

`agent_id` and `agent_type` are fields on the hook input in the Claude Agent SDK, and they identify which agent fired the hook. The hook input is the first argument of a programmatic hook callback, meaning a function passed to `query()` through the `hooks` option. The fields are useful because these callbacks also fire inside subagents. A Python callback can read them from `input_data`:

```python
async def log_agent(input_data, tool_use_id, context):
    print(input_data.get("agent_id"), input_data.get("agent_type"))
    return {}
```